**Restoring the original model does not restore auto mode**

A developer might switch a Claude Agent SDK session from a supported model to an unsupported one and back again, expecting classifier review to resume. It won't resume on its own. The first switch moved the session from `auto` to `default` permission mode (Claude Code v2.1.299 and newer), and the second switch changes only the model. The missing piece is an explicit request for the mode, `setPermissionMode("auto")` in TypeScript or `set_permission_mode("auto")` in Python; until one is made, `default` stays in effect.